**HTML as a Visual Medium in Claude Design**

Claude Design rests on an observation by its builder, Anthropic product designer Nate Parrott: Claude is really good with HTML. Most people regard HTML as the format for websites, but Parrott treats it as a rich, interactive visual medium. In his words from a July 24, 2026 article, "anything you can make in a slide deck, a video file, or a PDF, you can make in a web page." His early tool put this into practice with a split view, where the user chatted with Claude on the left and saw the HTML output on the right.

Generating HTML was useful but not sufficient, because product design is driven by applying knowledge of the product and brand a designer works on. Parrott therefore distilled the essence of Anthropic's brand into prompts, covering the fonts, colors, assets and principles that Anthropic's products use. With those prompts in his internal prototype, the output complied with the Anthropic brand guide.

The team later stopped describing the tool as one for product mockups. Claude Design became a means of producing any kind of visual communication, including slide decks, landing pages, one-pagers printed as a PDF, emails, animations and visuals for social media. Parrott places it "one click above product design," meaning that a person collaborates with Claude on visuals whose main job is communication and ideation.

Parrott also ties the tool's range and quality to model vision, saying that both grow as models improve at it. He wrote that Claude Opus 5, Anthropic's latest Opus-class model at the time of his article, was better than previous Opus models at reading charts, diagrams and screenshots. That made it powerful when paired with Claude Design for presentation-worthy decks and memos.